Twenty base64-encoded images of 7 MB each already add up to 140 MB, far below the 600-image count but above what the first-party Claude API accepts in one request, which is 128 MB (other platforms have different ceilings). Two steps address this. First, shrink dimensions or file sizes ahead of upload, for instance by downsampling, because large images in bulk may fail under 600 however they are referenced. Second, swap the embedded bytes for `file_id` references, obtained by uploading each image to the Files API.